A handler in the Go SDK's tool runner (beta) is the function that runs when Claude calls a tool through the Claude API. Any error it returns is converted internally into a tool result with `is_error: true`, and intercepting that error on its way to Claude is not currently supported. Custom error content comes from handling the failure in the handler and returning a result. `runSearch` below is your own function.

```go
func(ctx context.Context, input SearchDocumentsInput) (anthropic.BetaToolResultBlockParamContentUnion, error) {
	text, err := runSearch(ctx, input.Query)
	if err != nil {
		text = fmt.Sprintf("Search unavailable for: %s", input.Query)
	}
	return anthropic.BetaToolResultBlockParamContentUnion{
		OfText: &anthropic.BetaTextBlockParam{Text: text},
	}, nil
}
```